**Who does the session capture for Subtext, and what gets captured?**

Fullstory provides the capture for Subtext, the session replay plugin for agents in the Claude marketplace. Subtext's own listing describes that capture as best-in-class. It names four parts: Fullcapture behavior, pixel-perfect screenshots on demand, DOM diffs (comparisons of the page's structure), and windowed console and network context. For more detail, the listing points to the Subtext documentation, whose introduction is at https://subtext.fullstory.com/docs/introduction.